**Q: Does the figure in a Claude for Government spend alert show what we've spent? And will anything warn us before credit expires?**

The figure is no longer what you spent. Claude for Government release 2026.11.10.1 changed spend alerts, both the banner and the email, to say how much credit is left instead of how much was used. Read the amount as remaining credit.

For expiry, the same release added a note beside the credit balance on the organization's **Billing** and **Analytics** pages. Starting 30 days before credit expires, the note says how much credit expires and when.